The proof step of the `openshell-policy` quickstart (anthropics/claude-quickstarts) stands between an NVIDIA OpenShell sandbox and its worker. A sandbox receives no worker until its policy is proved to allow nothing beyond the ceiling, the signed file giving the maximum network access for that kind of agent. The proof happens at three moments: on the starting policy file before the sandbox is made, on what the gateway made of that file after creation, and on what the policy has become each time the sandbox is reused. CI runs the identical proof on every policy change.